**Narrowing the token permission to gateway calls**

A platform engineer for a ride-scheduling service is writing a custom IAM policy for Claude Platform on AWS, the Anthropic-operated platform accessed through an AWS account. Callers need `sts:GetWebIdentityToken`, because the gateway calls AWS STS as the caller to get a JWT for Anthropic. He would rather not let the role request such tokens for any purpose.

A condition solves this. It allows the action only when the gateway makes the call and names one of Anthropic's two audiences. The `AnthropicFullAccess`, `AnthropicLimitedAccess` and `AnthropicReadOnlyAccess` managed policies restrict it the same way.

```json
{
  "Effect": "Allow",
  "Action": "sts:GetWebIdentityToken",
  "Resource": "*",
  "Condition": {
    "ForAnyValue:StringEquals": {
      "sts:IdentityTokenAudience": [
        "https://api.anthropic.com",
        "https://platform.claude.com"
      ]
    },
    "StringEquals": {
      "aws:CalledViaLast": "aws-external-anthropic.amazonaws.com"
    }
  }
}
```

The policy must still grant `sts:TagGetWebIdentityToken` as well.